More than 20 million patients trust one service to find and book care, according to a listing in the Claude marketplace. The service in question is Zocdoc, whose plugin for Claude lets a user explore in-network doctors who accept new patients, compare ratings from real patients, and book without leaving the chat.